**Does it matter whether my event handler runs before or after the break checks when I read a Managed Agents stream?**

Run it first. The reference TypeScript loop for Claude Managed Agents calls `handle(event)`, your own processing function, on every event, so the one that ends the loop gets processed as well:

```ts
for await (const event of stream) {
  handle(event)
  if (event.type === 'session.status_terminated') break
  if (event.type === 'session.status_idle') {
    if (event.stop_reason.type === 'requires_action') continue
    break
  }
}
```

`stream` comes from `client.beta.sessions.events.stream(session.id)`. The loop has two exits: a `session.status_terminated` event, or a `session.status_idle` event whose `stop_reason.type` is anything but `requires_action`. An idle with `requires_action` means the agent is waiting on your client, so the loop continues. On a self-hosted sandbox, confirm there is really a pending call to answer, or that `continue` can wait forever.